If a link you saw earlier has vanished from the footer in Claude Code, the badge limit may be the reason. The footer holds no more than five regex-driven badges, and a newer match pushes out the oldest one. For example, a sixth match after five badges are showing replaces the first. The `/clear` command also takes the badges away. This behavior belongs to `footerLinksRegexes`, the user or managed setting that converts IDs in tool results and Claude's replies into links.